UpdateSession (`POST /v1/sessions/{session_id}`) offers two actions on a `budget` that a Claude Managed Agents (beta) session already has. The budget is the session's cost cap, and its amount is in cents, so "500" means $5. The first action moves the cap higher or lower, on the condition that the new value exceeds the list cost consumed so far. The second removes the cap:

```json
{"budget": null}
```

Removal is one-way. That session cannot have a budget put back.